Chasing the lightest bracket, a weight-reduction engineer worries that a design which never got built could win simply because it has no mass figure. The variant manifest contract in the claude-for-manufacturing plugin (GitHub repository anthropics/claude-plugins-official) guards against this. The manifest lists design variants for the `trade-study-report` skill to compare. In the contract's sample worked example, failed V-005 and skipped V-006 both stay in, with `document_ref: null`, empty `properties` and an explanatory `status_detail`:

```yaml
- variant_id: V-006
  parameter_values: { wall_thickness: 4.0, rib_count: 3 }
  status: skipped
  status_detail: "Requested hole_pattern variation is not a driving parameter in the base model; see parametric_check.requested_not_driving."
  document_ref: null
  properties: {}
```

`trade-study-report` must report such variants as unevaluated options. It must not score them at zero, which would rank them best on any lower-is-better mass criterion.